Probe objects for the transcripts setup check go under `transcripts/test-setup/*` in a customer-held Amazon S3 bucket for Enterprise Frontier Safeguards (EFS) on Claude Platform, and the check cannot write, list or delete anywhere else in the bucket. Three CloudFormation statements on the transcripts role cover the job: `SetupCheckWritesItsProbe`, `SetupCheckListsItsProbe` and `SetupCheckRemovesItsProbe`. The first allows a write only if it asks for SSE-KMS (`aws:kms`), names the stack's key and includes `If-None-Match`. All three require the session's source identity, its job label, to be `anthropic-efs-transcripts-check`.